# Recipe: computer use on a limited executor

**Situation.** Your executor, the code that performs Claude's desktop actions, handles one action for each round trip to the Claude API and can't produce zoomed images. You are using `computer_toolset_20260801` and want prompt caching on the tool definition.

**Step 1. Withhold zoom.** The `zoom` member tool is on unless you turn it off, and the switch lives in `configs`. Leave out `enable_zoom`, a parameter of earlier tool versions that now triggers an `invalid_request_error`.

**Step 2. List only what changes.** `configs` is keyed by member name. All 17 members begin with `enabled` at `true` and with `defer_loading`, the tool search setting, at `false`. The 16 members that you don't mention keep those values.

**Step 3. Place the cache breakpoint.** `cache_control` belongs on the toolset entry itself and is entry only.

```json
{
  "type": "computer_toolset_20260801",
  "configs": {
    "zoom": { "enabled": false }
  },
  "cache_control": { "type": "ephemeral" }
}
```

**Step 4. Ask for one action at a time.** Computer use calls often come several to a turn, which is called a batch action. In the request's `tool_choice`, set `disable_parallel_tool_use` to `true`. Each turn then contains at most one member `tool_use` block. This flag is not a parameter of the toolset entry.

**Step 5. Handle stray calls.** If a call arrives for a member that you withheld or never implemented, answer that block with a `tool_result` that has `is_error: true`.

**If the executor later supports batches.** Remove the flag from step 4, and note how breakpoints behave inside the conversation: one set on any `tool_use` or `tool_result` block within a batch takes effect where the batch ends, not at the block that carries it.